Creating, getting, listing and updating a document-review Agent from Claude are handled by `kolena_create_agent`, `kolena_get_agent`, `kolena_list_agents` and `kolena_update_agent`. Folders have a shorter set of three, for creating, listing and updating: `kolena_create_folder`, `kolena_list_folders` and `kolena_update_folder`. All seven tools belong to the Kolena connector in the Claude marketplace, where an Agent means a repeated document review that Kolena has codified into rules.